`docker volume inspect -f '{{.Mountpoint}}'` reports where a volume sits on the host, which lets you back up a session's files when the disk is full in self-hosted Claude Managed Agents on Docker Compose. Copying through a container fails in that condition. On Linux, archive the files straight to another disk before you delete the volume, since deletion is permanent. This backup step is optional.

```bash
(umask 077 && sudo tar \
  -C "$(docker volume inspect -f '{{.Mountpoint}}' <volume-name>)" \
  -cf - . > <file-on-another-disk>)
```